# Review comments on a Claude API savings report

A developer shipped prompt caching and a lower effort setting for a Claude API workload that has no eval or other outcome check, then posted this summary:

```
Changes:  prompt caching, lower effort
Quality:  read five answers before and after, looked fine
Before:   last week's usage, wide buckets, one reporting API
After:    today's usage, hourly buckets, a different reporting API
API key:  shared with two other services
```

**Quality line.** A manual spot-check of a few real answers can gate caching, which is a free win (it saves money without lowering output quality). It never clears lower effort, which trades intelligence for cost. Please back the effort change out. A cost-only effort sweep would still help: run the usual matrix with no pass-rate column and show every task's outputs at each setting next to each other.

**Before and After lines.** These readings are not comparable. Take both from one API at one bucket width, start and end each range on bucket boundaries, and keep `ending_at` no later than a `data_refreshed_at` you have already observed.

If the numbers are wanted today, a Console organization can compare tokens through `usage_report/messages`, using hourly buckets on both sides. Today's dollars are in no legacy report. Read them from `/analytics/cost`, and only after its `data_refreshed_at` covers both the before and the after range.

**API key line.** The usage and cost reports confirm savings after cutover only for traffic that can be attributed to the workload. With three services on one key, this traffic may not be separable. Where those reports cannot be used, log `response.usage` in the application. Adding it is a free win in itself, and it provides the measurements for subsequent cost changes.